`{type: "adaptive"}` as the `thinking` value on Claude Opus 5 is equivalent to omitting `thinking`: both run adaptive thinking on the Claude API.

```json
"thinking": {"type": "adaptive"}
```

Raw thinking tokens are never returned by this model. Opus 5 supports the full effort ladder through `max`. The alternative `thinking: {type: "disabled"}` is available only at effort `high` or lower, and combining it with `xhigh` or `max` yields a 400 error.